**Letting the engineer accept the risk before the batch runs**

An engineer who learns of a broken assembly reference only after a batch of design variants has finished never had the chance to weigh that risk. Avoiding this outcome takes more than recording `external_references_present`. When a CAD model refers to geometry in another document, the engineer needs to hear, ahead of generation, what is referenced and that generating variants can break it. Claude is instructed to give exactly that warning by design-space-explore, a skill in Anthropic's Claude for Manufacturing plugin.